Some browser interactions need a key to stay down for a while before it is let go. In the Claude Messages API, the browser toolset covers this case with an action that keeps a key or chord pressed for a set duration and releases it afterward. No separate key vocabulary is involved, because the names and the "+" chord notation carry over from the toolset's `key` action. The action is named `hold_key`, and `BrowserHoldKeyInput` describes its input.

```json
{
  "text": "Tab",
  "duration": 1
}
```